**`thinking` and `redacted_thinking` blocks in a manual fix**

Both `thinking` and `redacted_thinking` blocks count when you clear the Claude API error "The block is bound to a different conversation" by hand on a preserved-thinking model such as `claude-fable-5-2`. Remove the block the error names and every block of those two types after it. Otherwise the same error names the next invalid one. Keep all other blocks, send the request again, and don't put the removed blocks back. Histories with `role: "system"` messages or two same-role messages in a row need all blocks of both types removed.